**Who picks the models for a migration's subagents**

Letting subagents run on an untriggered default counts as a process violation and must be entered in RULEBOOK.md under Deviation log. The choice of model tiers belongs to the human, who settles it at the feasibility gate through prompt 00's Model plan section. From there the decision carries into each post-feasibility prompt, 01 through 06, by way of explicit `[model]` placeholders. Anthropic's Claude Code Migration Kit, a kit for language migrations with Claude Code, describes this binding model plan in its CLAUDE.md.